**Chicken-and-egg problem: I've been reading marketplace IDs off existing plugins, but this marketplace has none yet. Do I have to add a dummy plugin first?**

A placeholder isn't needed for an ordinary marketplace. Call `GET /v1/organizations/plugin_marketplaces` in the Claude Enterprise Plugins API with a key that has `read:plugins`. The list includes marketplaces that hold no plugin yet, so you can take the `id` from there and use it to upload into the marketplace or to filter the plugin list.

The library marketplace is the one that behaves differently. It does not appear in the list until something has first been created in it. That first item can be created in claude.ai or through the API, and the library marketplace is listed from then on.